A marketplace synchronized from Git gets new plugin versions from its repository. To store a new version, change the files in the repository, and the next synchronization stores the result. The Claude Plugins API cannot start a synchronization. A person who manages the marketplace can start one in claude.ai instead of waiting for the next one.